A team on Claude Platform on AWS can connect Claude to remote Model Context Protocol (MCP) servers from the Messages API, and so can a team using Microsoft Foundry. The same holds for the Claude API and for Claude Models on Google Cloud (Anthropic managed). What these four platforms share is the MCP connector, which each of them offers with beta status.